**How to set up linked billing for OpenArt**

OpenArt, listed on the Claude Marketplace as an AI video agent powered by Claude, plans and produces ads, series and brand films from brief to final video. It supports linked billing, a feature in beta under which Anthropic bills a customer for the Claude usage that takes place in OpenArt.

1. **Check who bills your organization.** Linking is available if Anthropic bills your Claude Platform organization directly. Confirm that this describes your organization before going further.

2. **Link the organization in OpenArt.** The link is made on OpenArt's side. Once it is in place, Anthropic bills you for the Claude usage there.

3. **Know your two ways to pay.** You can draw on an existing Anthropic commitment, or you can pay as you go.

4. **Review any credits you hold.** Some credits can't be used with linked billing, so don't assume that a credit balance will cover Claude usage in OpenArt.

5. **Budget separately for OpenArt's own charges.** Any subscription that OpenArt charges is billed separately and is not folded into Anthropic's bill for Claude usage.

A linked customer who also pays for an OpenArt subscription therefore has two charges to track: Claude usage in OpenArt, billed by Anthropic, and the subscription, billed apart from it.